*Unassigned* and *not yet investigated* are labels on the claude-for-manufacturing plugin's Quality Register page that stand in for missing values. The first appears when no person has been recorded as responsible, meaning the `owner` field is null; the reader of the record never supplies a name of its own. The second appears when the investigation fields that the `root-cause-capa` skill writes from the 8D are still null. Both behaviors are set by the quality register record contract.